**Telling bad input from server errors in Python batch results**

*Which attribute separates "my fault" from "server's fault" on an `errored` Message Batch result? Python SDK.*

Read `result.result.error.error.type`, with `error` appearing twice. In Claude's Message Batches API, a value of `invalid_request_error` means the request body has to be fixed before you send it again. Any other value can be treated as a server error, and that request can be retried directly.

```python
import anthropic

client = anthropic.Anthropic()

needs_fix, retry = [], []
for result in client.messages.batches.results("msgbatch_01HkcTjaV5uDC8jWR4ZsDV8d"):
    outcome = result.result
    if outcome.type == "errored":
        if outcome.error.error.type == "invalid_request_error":
            needs_fix.append(result.custom_id)
        else:
            retry.append(result.custom_id)
```

Neither group is billed, because `errored` requests aren't charged.